**No synchronized halt at the spending limit**

Monitoring code should not assume that a Claude Managed Agents (beta) multiagent session freezes all at once when its spend hits the cap. A request already in flight is allowed to complete, so a thread in the middle of one keeps going briefly, even though a sibling thread has already paused. Both threads are governed by the same shared session budget; they simply arrive at the pause on their own timing. The thread that has stopped shows the stop reason `budget_reached`.